Code that adds a pasted paragraph and a question about it as two separate `user` entries has no need to merge them or to slip a placeholder reply in between. The Claude API accepts the pair as written and joins the two into one turn itself. The behavior holds for back-to-back entries of the same role in `messages`, which are known as consecutive same-role messages.

```typescript
const response = await client.messages.create({
  model: "claude-opus-5-6",
  max_tokens: 16000,
  messages: [
    { role: "user", content: "The train leaves at 9:40 and arrives at 11:05." },
    { role: "user", content: "How long is the trip?" },
  ],
});
```